**I just finished experimenting with a Managed Agents agent in a notebook. I was looking for how to tidy up the agent and the environment I made. What do I call?**

Archive them both. With the Anthropic Python SDK, the agent and the environment each have their own archive call:

```python
client.beta.agents.archive(AGENT_ID)
client.beta.environments.archive(ENV_ID)
```

`AGENT_ID` is the `id` returned by `client.beta.agents.create`, and `ENV_ID` is the `id` returned by `client.beta.environments.create`. The environment is the container template that the agent runs in, and it is a separate resource from the agent. The Claude Cookbook prompt versioning tutorial for Managed Agents ends with these two calls, agent first and environment second.